# A morning of triage: routing requests in a Claude admin queue

An operations engineer looks after two Claude organizations at one company. The Claude Console organization is where developers build with the Claude API, and the Claude Enterprise organization is where employees use claude.ai. Three automation requests arrived overnight, and the engineer labels each with the Anthropic API that fits.

She sorts by job, using four categories:

- managing the organization: Admin API
- token and cost figures: Usage and Cost Analytics API
- Claude Code use or Claude Enterprise use: Analytics APIs
- activity records: Compliance API

**Request 1, from the platform team:** "We keep a workspace per environment and want to manage them from our tooling." Workspaces are the parts of a Claude Console organization in which requests run. This is management work, so she writes *Admin API*, which handles a Console organization's workspaces along with its members and Developer API keys.

**Request 2, from the training lead:** "Can a weekly job report how employees are using Claude?" The employees are in Claude Enterprise, and the question is about use, with no mention of spend. Reporting how people use Claude in Claude Enterprise from code is a job for the Analytics APIs, and she labels it accordingly.

**Request 3, from a backend developer:** "I want a program to manage the keys our services use to call Claude." Those are Developer API keys, which call Claude in one workspace or several. They live in the Claude Console organization, so the label is again *Admin API*.

Nobody asked for cost totals or activity records, which leaves the Usage and Cost Analytics API and the Compliance API without tickets today.